**Getting past the first page of a project's attachments**

When a claude.ai project's attachment listing comes back with `has_more` set to `true`, more pages remain, even if the current page was short or empty. The Claude Enterprise Compliance API continues from an opaque token: copy `next_page` into the `page` parameter of the next request.

```bash
curl --fail-with-body -sS -G \
  "https://api.anthropic.com/v1/compliance/apps/projects/$PROJECT_ID/attachments" \
  --data-urlencode "page=$NEXT_PAGE" \
  -H "x-api-key: $ANTHROPIC_COMPLIANCE_ACCESS_KEY" \
  -H "anthropic-version: 2026-10-21"
```

Stop only once `has_more` turns `false`. The endpoint being paged here is List project attachments.